The `dcf-model` skill, Anthropic's discounted cash flow (DCF) model builder in the financial-services repository, sets three formatting rules for its sensitivity tables, the grids of implied share prices at the bottom of the DCF sheet. Cells get conditional formatting, with a green scale for higher values and a red scale for lower values. The base case cell is set in bold. One to two blank rows are left between tables.